A code-review bot holds long conversations with thinking turned on. Once a backup model takes over on turn twelve, the developer worries about the reasoning saved in turns one through eleven, and drafts a routine that scrubs it all.

The routine isn't needed for those turns. The client-side refusal fallback middleware in the Claude SDKs (beta; Python, TypeScript, C#, Go, Java, PHP, Ruby) retries refusals on listed models and puts a `fallback` block at each handover. Thinking blocks in turns that contain no `fallback` block are forwarded without change. The Claude API then discards any that the fallback model can't read.

Only a turn that does contain a `fallback` block is treated differently. There, C#, Go and Java remove thinking blocks before the last `fallback` block, while Python, TypeScript, Ruby and PHP leave that job to the developer.